**Startup check in Python: is this key pointed at the right workspace?**

*I want my service to print its workspace at boot so we notice a wrong key. Using the Anthropic Python SDK. I guess I need an admin key for that?*

An Admin API key is the wrong credential here. Set `ANTHROPIC_API_KEY` to a key scoped to a single workspace, send a Messages API request through `with_raw_response`, and read the `anthropic-workspace-id` header from the result:

```python
import anthropic

client = anthropic.Anthropic()

response = client.messages.with_raw_response.create(
    model="claude-opus-5-6",
    max_tokens=1024,
    messages=[{"role": "user", "content": "Startup check"}],
)
workspace_id = response.headers.get("anthropic-workspace-id")
print(f"Workspace ID: {workspace_id}")
```

Calling `create` through `with_raw_response` is what gives you access to `response.headers`. The printed value is a `wrkspc_`-prefixed ID, such as `wrkspc_01JwQvzr7rXLA5AGx3HKfFUJ`, which you can compare with the one you expect.